**Was AppFolio already working on AI before it adopted Claude? I had the impression it had a machine learning background.**

Yes, that impression is correct. Christfried Focke, Chief Scientist at the real estate software company AppFolio, gave the timeline in Anthropic's case study on the company: "We've been investing in AI for over five years now, starting with traditional ML." He added that about three years before he spoke, AppFolio began investing in a platform approach "to democratize AI across all our product development teams." Both time spans are counted back from when Focke was quoted. The case study presents AppFolio's adoption of Claude as building on those years of investment.